**We keep one long-lived session per customer. If we roll out dynamic workflows on the shared agent, do all those sessions pick it up?**

They don't. In Claude Managed Agents (beta), a session copies the dynamic workflows setting from its agent at the moment the session is created. Dynamic workflows let the agent write a workflow and run it across many agent threads. Updating the agent later changes nothing for sessions that already exist, so only sessions created after your rollout get the feature.

The same rule applies in the other direction. Sending `workflows: {"type": "disabled"}` in `agents.update()` won't take the feature away from a session created while it was on. To move a customer to the new setting, create a new session from the updated agent.